**Viewer-account connector calls in Claude Code artifacts**

MCP connector calls from a published Claude Code artifact (a live web page on claude.ai) run by default under the account of the person viewing the page, not the publisher's. Two colleagues opening one dashboard can therefore see different data, depending on what their accounts can access. Live sharing is the exception: if you turn it on for a dashboard, the calls you share run through your account, so check what data the dashboard shows before sharing it. Connector calls require Claude Code v2.1.209 or later and a Pro, Max, Ultra, Team, or Enterprise plan.